Post-edit verification is part of implementing the Claude API's text editor tool (`str_replace_based_edit_tool`) well. After Claude changes a file, for instance through a `str_replace` or `insert` command, check the result. There are two ways to go about it: run tests, or confirm by other checks that the code still works as expected.